`devexpress-visual-studio-rider-report-design` is a skill in Dx Reporting, the Claude marketplace plugin for DevExpress XtraReports. The listing calls it an expert skill for creating and modifying DevExpress XtraReport layout code in Visual Studio and JetBrains Rider. Its coverage includes writing and editing `*.Designer.cs` files, the `InitializeComponent` structure, bands and controls.